The `--cli` mode of the MCP Inspector is meant for scripted checks of an MCP server, such as CI and smoke tests. The `--method` flag picks the operation: `tools/list` lists the tools, and `tools/call` invokes one by name with an argument. The `build-mcp-server` skill demonstrates both against its scaffold's example `search_items` tool:

```bash
npx @modelcontextprotocol/inspector --cli http://localhost:3000/mcp \
  --transport http --method tools/list

npx @modelcontextprotocol/inspector --cli http://localhost:3000/mcp \
  --transport http --method tools/call --tool-name search_items --tool-arg query=test
```